A participant can drop out of a Zoom session and come back, and one user can rejoin several times. Code that counts Zoom SDK usage minutes therefore has two cases to cover, which go by the labels "Handle reconnections" and "Deduplicate participants". Both labels are best practices for accurate tracking in the minutes-calculation guide of the partner-built Zoom plugin for Claude, published in the GitHub repository anthropics/knowledge-work-plugins.